An organization launching Claude Tag, Claude in its Slack channels, finds `$2,500` already chosen as the monthly cap if it has no earlier Claude Tag limit. The Owner can switch to `$500`, `$1,000`, `$5,000` or **Unlimited**, or select **Custom** and enter US dollars up to a maximum of `$1,000,000`. These choices make up the spend limit picker on the launch step. Some Owners never see it: when the **Buy usage credits** step appeared during setup, the launch step omits the picker, and they set the cap at `claude.ai/admin-settings/usage/claude-tag` once Claude Tag has launched.